Help desk technician Lena has a ticket: several computers at her university have shown an unfinished migration for a week, and a colleague deleted the progress file on one of them.

That file is `history-import-status.json`, written per user by Claude Desktop 4.16336.0 and later during a move from a cloud provider to Claude Enterprise. An entry can remain `in_progress`, with unrun steps listed in `pending`, in four situations:

- The user hasn't opened Claude again yet.
- Tasks run only in the VM sandbox in Claude Enterprise. Claude then writes `Cowork is not in host-loop mode` to `main.log` each time it opens.
- The skills settings are turned off.
- Anthropic has paused a step.

Lena checks these in turn. The deleted file comes back, because Claude writes it again the next time it opens signed in to the organization.